`draining` is the status of a customer-owned storage bucket that Claude Platform workspaces have stopped using. Anthropic's daily check covers buckets in this status, along with each bucket that a workspace uses for Sealed Safety Data. That check produces the `external_storage.failed` and `external_storage.recovered` events of organization webhooks (beta). For a bucket that receives only Transcripts and Safety Cases, don't rely on these events.